In the onboarding notes for a car-rental quoting bot, someone wrote two ways to get organization-wide rights in the `ant` CLI and labeled them "equivalent." They aren't.

```bash
# First choice
ant auth login --profile admin --admin

# Fallback only
ant auth login --profile admin --scope "org:admin"
```

`--admin` adds the `org:admin` scope (the permission to manage the organization) to the scopes that a sign-in already requests. `--scope "org:admin"` is for one situation: the first form failed with `This organization doesn't allow signing in without an API key`. In that case, rerun the admin setup commands with `--scope "org:admin"` in place of `--admin`.

The fallback has a cost. Its token can manage the organization but can't call Claude, so the team couldn't use it to try out the bot's prompts. Both forms require the admin role.